**The life of a skill in the single-agent-loop-kit's contribution template**

The `CONTRIBUTING-skills.md` template in anthropics/single-agent-loop-kit sets conditions at several points in a skill's existence, from its creation to its deletion. A skill here is something the single agent loads on demand.

**At creation.** The skill gets a named owner and a name that no other skill already uses. The template requires that two skills with one name fail to load rather than replace each other.

**Before review.** The skill must come with its own eval, either in the same folder or linked from it. It must have been tested with and without the skill, and the score must be better with it. The shared end-to-end eval must have been run and must not have gotten worse. These are among the conditions that all have to be true before the skill is ready for review.

**At every model upgrade.** Passing review once does not secure the skill a permanent place. Each time the model is upgraded, the skill's owner reruns the same with-and-without test. Skills that no longer help are deleted by their owners.

**After a quarter without use.** A separate rule concerns usage rather than scores. A skill that nobody has loaded in a quarter gets deleted. The `/skill-doctor` command shows skill usage.

A skill can therefore be retired on either of two grounds: the with-and-without test after a model upgrade shows it no longer helps, or it has gone a quarter without being loaded.